**Post-incident review: code execution output vanished after web search was added (Go)**

**Background.** A reporting service calls Claude through the Anthropic Go SDK with `CodeExecutionTool20260521Param`, the non-beta code execution param that works on `client.Messages.New`. That param returns its output as a `BashCodeExecutionToolResultBlock`, and the service had a handler for that block type alone.

**What happened.** A release added web search to the same request. Afterwards some reports showed no execution output.

**Root cause.** When another tool in a request names code execution in its `AllowedCallers`, execution output can be delivered as a `CodeExecutionToolResultBlock`. Web search does this by default from `web_search_20260209` onward. The type switch had no case for that block, so those results were skipped.

**Second defect.** The first patch printed `Content.Stdout` for every `CodeExecutionToolResultBlock`. An encrypted result has no `Content.Stdout`; it still offers `Content.Stderr` and `Content.ReturnCode`. Only unencrypted results carry stdout.

**Final code.** Both cases branch on `b.Content.Type` before touching other fields, because `b.Content` is a union:

```go
switch b := block.AsAny().(type) {
case anthropic.BashCodeExecutionToolResultBlock:
    if b.Content.Type == "bash_code_execution_result" {
        fmt.Println("stdout:", b.Content.Stdout)
        for _, output := range b.Content.Content {
            fileIDs = append(fileIDs, output.FileID)
        }
    } else {
        fmt.Println("error:", b.Content.ErrorCode)
    }
case anthropic.CodeExecutionToolResultBlock:
    switch b.Content.Type {
    case "code_execution_result":
        fmt.Println("stdout:", b.Content.Stdout)
    case "encrypted_code_execution_result":
        fmt.Println("exit:", b.Content.ReturnCode, "stderr:", b.Content.Stderr)
    default:
        fmt.Println("error:", b.Content.ErrorCode)
    }
    for _, output := range b.Content.Content {
        fileIDs = append(fileIDs, output.FileID)
    }
}
```

Files that Claude wrote are listed in `b.Content.Content` with one `FileID` apiece, and the service now collects them from either block type.